**Authenticating Claude Code where no browser login is possible**

CI pipelines and scripts often can't open a browser, so Claude Code accepts a long-lived OAuth token there. Running `claude setup-token` produces it, and the value goes into the `CLAUDE_CODE_OAUTH_TOKEN` environment variable. On a machine where that variable is present, `/login` moves only the running session to the fresh login. For later sessions to use that login too, delete the variable from the shell profile and from any settings file able to define it, user settings included.